Resending values that a resource already has normally causes no write in the Claude Tag API, the beta API for Claude Enterprise organizations that manages Claude Tag in Slack. Requests carrying a credential's secret behave differently. Whether or not anything differs from what is stored, such a request always shifts the timestamp in the credential's `updated_at` field (Java and PHP: `updatedAt`; C# and Go: `UpdatedAt`).